Before asking any coding question, Daniel, a graduate student maintaining his lab's analysis scripts, gathers the files he thinks matter and gets them ready to attach one by one. He often guesses wrong and has to add more.

Claude Code makes that preparation unnecessary. It reads files on demand, so there is nothing to upload or attach. Daniel only has to open the project. In Claude Desktop, that means starting a new session in the "Code" tab and choosing the folder of the repository he wants to work on. In the terminal, he starts Claude Code from inside the repository:

```
cd path/to/your/project
claude
```

With the project open by either route, he types his question about the scripts, and Claude reads the files as it needs them.